# Search list: five strings to look for when adopting the Anthropic Go SDK v2

Go SDK v2 targets Claude API version `2026-10-21`. Search your code and deployment settings for each string below.

**`WithConfigQuiet`**
Change it to `option.WithConfig`. The quiet variant suppressed a warning that only v1 logged. With the warning removed, the two options do the same thing, and `option.WithConfigQuiet` is deprecated.

**`DefaultClientOptions`**
If the result of `anthropic.DefaultClientOptions()` is handed to `anthropic.NewClient`, take it out. `NewClient` applies it already, and passing it explicitly turns any credential found in the environment into one that you passed.

**`WithProfile`, `WithConfig`, `WithFederationTokenProvider`**
Check whether the process also has `ANTHROPIC_API_KEY` or `ANTHROPIC_AUTH_TOKEN` set. Those variables beat these three options in v1. In v2, a lone credential option stands as written:

```go
// v2 uses the "work" profile even when ANTHROPIC_API_KEY is set
client := anthropic.NewClient(option.WithProfile("work"))
```

**`WithHeaderDel("X-Api-Key")`**
Where it accompanies a per-request token, delete it. A credential option on a request substitutes for the client's credential during that request:

```go
client.Messages.New(ctx, params, option.WithAuthToken(token))
```

**`ANTHROPIC_CUSTOM_HEADERS` and `ANTHROPIC_WEBHOOK_SIGNING_KEY`**
Look in shell profiles, container definitions and CI settings. Version 1 read these two variables only when no credential existed in the environment or in a profile on disk. Version 2 applies them to every client built by `anthropic.NewClient`. A value that v1 skipped on a host that exports an API key takes effect after the upgrade, so confirm that it is still wanted.